**`org_external_storage_activated` in the Compliance API**

`org_external_storage_activated` is an activity type in the Claude Compliance API feed, available through `GET /v1/compliance/activities`. It records that an organization activated its External Storage after the storage passed verification. External Storage is a bucket that the organization owns and has registered. The registration itself is a separate activity type, `org_external_storage_created`. The activation entry names the storage through `external_storage_id`.